**The order of a Sonnet 5.6 and Opus 5.6 handoff matters**

Consider an agent that starts a task on Claude Sonnet 5.6 and escalates to Claude Opus 5.6. Its reasoning goes along, something that no other destination model offers for Claude Sonnet 5.6. Now reverse the order, with Claude Opus 5.6 first and Claude Sonnet 5.6 second: the earlier reasoning isn't kept. The asymmetry comes from how `thinking` blocks, the parts of a response that hold the model's reasoning, carry over between these two models, which is in a single direction.